# Code review: bumping Anthropic.Bedrock from 0.8.0 to 0.14.0 in a C# service

**Pull request description:** "Upgrade the Anthropic C# SDK's Anthropic.Bedrock package to 0.14.0 so that we can call claude-fable-5 and see SDK spans in our OpenTelemetry traces." The deployment settings in the change include this line:

```bash
ANTHROPIC_OPEN_TELEMETRY=false
```

**Comment 1 (blocking).** This variable works against the goal. Setting `ANTHROPIC_OPEN_TELEMETRY=false` is one of the two ways to disable the native OpenTelemetry tracing that 0.14.0 added on 2026-10-14. The other is initializing the client with `OpenTelemetry = false`. Remove the variable and confirm that the client setting is absent too.

**Comment 2 (blocking).** The change never registers the SDK's span source. The tracer provider, which collects the spans, needs the source `com.anthropic.sdk.csharp*` added to it.

**Comment 3.** The model goal is covered. Support for claude-fable-5, along with claude-mythos-5, came in 0.9.0 (2026-06-09), which also supported server-side fallbacks on refusal. Please state whether our API provider supports server-side fallbacks. If it does not, the same 0.9.0 release added a client-side fallbacks middleware for that situation.

**Comment 4 (informational).** The bump crosses other feature releases that the description should mention:

- 0.11.0 (2026-07-16) added support for MCP Tunnels and for dreaming.
- 0.12.0 (2026-08-19) marked the Files and Skills APIs as generally available (GA) and added the computer use and browser use toolsets.

**Verdict:** changes requested. Comments 1 and 2 must be resolved before the SDK's spans can reach our traces.